**Running more than one Claude task at once**

*I've got Claude working on some research and now I need a spreadsheet built too. Do I have to wait for the first job to finish before I start another?*

No waiting is required. The unified Claude experience, in which chat and Claude Cowork share one conversation, lets you have several tasks running at the same time. Claude works through the steps of a multi-step task on its own, so you can hand over the spreadsheet while the research is still going. The unified experience is available on Pro, Max, and Ultra plans, and on Team and Enterprise plans where **Chat and Cowork unified** is turned on.